**New to this. Where does my API key go when I use Claude from Rust? I'd rather not paste it into main.rs.**

You can keep it out of your code. In the Anthropic SDK for Rust (the `anthropic` crate from version 0.1.0, in public beta), `Client::from_env()` creates a client that reads the API key from the `ANTHROPIC_API_KEY` environment variable. Set that variable in the environment where your program runs, then build the client:

```rust
use anthropic::Client;

#[tokio::main]
async fn main() -> anthropic::Result<()> {
    let client = Client::from_env()?; // reads ANTHROPIC_API_KEY
    Ok(())
}
```

The call is followed by `?`, so an error is passed up to the enclosing function, which here returns `anthropic::Result<()>`. The resulting `client` is what you use to send requests to the Claude API.